**Why forking a stored session rewrites its entries**

A byte-for-byte duplicate of a session transcript keeps pointing at the session it came from, because the old ID is embedded in the entries. For that reason the Claude Agent SDK avoids `CopyObject` or any copy done at the level of the `SessionStore` adapter when it forks a session held in external storage. Each `sessionId` field gets rewritten and the message UUIDs get remapped, after which the changed entries are appended under a new key. In TypeScript, the function that does this work is `forkSession({ sessionStore })`.